# How to send Claude Code telemetry to an OTLP collector from your shell

These steps connect Claude Code to an OpenTelemetry backend with the OTLP exporter. Set every variable before you run `claude`.

**1. Turn telemetry on and pick exporters.** Each exporter is optional. Metrics can use `otlp`, `prometheus`, `console`, or `none`. Logs, which carry events, can use `otlp`, `console`, or `none`.

```bash
export CLAUDE_CODE_ENABLE_TELEMETRY=1
export OTEL_METRICS_EXPORTER=otlp
export OTEL_LOGS_EXPORTER=otlp
```

**2. Tell the OTLP exporter where to send data.** Give it a protocol and an endpoint. The headers line is needed only if your collector requires authentication.

```bash
export OTEL_EXPORTER_OTLP_PROTOCOL=grpc
export OTEL_EXPORTER_OTLP_ENDPOINT=http://localhost:4317
export OTEL_EXPORTER_OTLP_HEADERS="Authorization=Bearer your-token"
```

**3. Shorten the wait while you debug.** Export intervals are given in milliseconds. By default Claude Code exports metrics every 60000 ms and logs every 5000 ms. A value of 10000 brings the metrics interval down to 10 seconds.

```bash
export OTEL_METRIC_EXPORT_INTERVAL=10000
export OTEL_LOGS_EXPORT_INTERVAL=5000
```

**4. Start Claude Code.**

```bash
claude
```

**5. Confirm that data arrived.** The check depends on what you export. With metrics enabled, search your backend for `claude_code.session.count`, a metric that Claude Code emits at the start of a session. With logs only, submit a prompt and then look for the `claude_code.user_prompt` event.

**6. Restore the intervals.** Reduced intervals are a debugging aid, so reset them for production use.